Dmitri administers the authorization server that his company's Model Context Protocol (MCP) servers rely on. Client developers have asked him to make the server identify itself when it answers a login, even a failed one.

MCP proposal SEP-2468 (created 2026-03-25, Final) covers this. MCP authorization servers SHOULD include an issuer (`iss`) parameter in authorization responses, error responses included, as RFC 9207 defines it. A server that does so MUST advertise the fact in its authorization server metadata:

```json
{
  "authorization_response_iss_parameter_supported": true
}
```

Dmitri has two jobs that belong together: add `iss` to both successful and error responses, and set that metadata flag. Sending the parameter is a recommendation, but once his server sends it, advertising it is mandatory. He should confirm against the current MCP specification, because the proposal does not reflect later changes.